Twenty minutes ago, Arjun committed his repository's first configuration for letting Claude handle pull requests from a schema-generation bot. He tried it on the bot's newest pull request on github.com, saw nothing happen, and began hunting for a typo.

The cause may be timing. PR Steward, a Claude Code feature, works on another service's bot only when the `steward:` block in `.claude/skills/steward/SKILL.md` lists it. If that block was added less than an hour ago to a repository that had none, PR Steward may not start on bot pull requests yet. Arjun's repository fits both parts: the block is new, and there was no earlier one.

He waits up to an hour and then comments on the bot's pull request:

```
@claude steward
```

If it still doesn't start, he moves on to other causes, such as a **Manual** repository setting or an unreadable block.